**Byte-stable tool lists and attachments on cloud providers**

Keeping the tool list byte-for-byte the same through a conversation, with late-connecting tools loading deferred rather than rewriting the list, is how first-party Claude Code sessions work. So is passing environment, model and settings details as attachments from the system prompt. Claude Code 2.1.268 brought both behaviors to sessions running on Bedrock, Vertex and Foundry.